Claude Duet, Anthropic's app with Claude as a proactive agent, opened as a research preview for individual accounts, as announced on October 21, 2026. Three plans were covered: Pro, Max, and Ultra. The changelog entry said that access is by waitlist and that the rollout starts with subscribers in the US.